**Telling verified transcript content from exceptions**

Most messages in a Claude Enterprise local session transcript hold verified content that the Claude API captured. Three exceptions exist: content that cannot be returned (`content_unavailable`), assistant history supplied by the client (`client_asserted`), and records the endpoint generated itself (`synthetic_marker`). A reader should keep these in the record as unavailable or unverified rather than regard them as gaps, and should not fail on an unfamiliar type or reason. The Compliance API reports the distinction in each message's `provenance`, which is `null` for verified content and an object with a `type` otherwise.